**Q: In the Agent SDK workshop's guided demo, what makes the agent actually research a company, and where can I see how that's written?**

Turn on `ENABLE_TOOLS` in `config.py`. That is Stage 1 of `01-guided-demo` in the `anthropics/agent-sdk-workshop` repository, and it takes the agent from plain chat with a system prompt to being able to look things up while it prepares the company briefing. After flipping the switch, run `./workshop demo` from the repository root and compare the output with the Stage 0 baseline.

The research tools live in `tools.py`, where they are defined in Python with the `@tool` decorator. Stage 1 is the time to open that file and see how they are written. You don't change it, since `config.py` is the only file you edit.